Whether a signature carries the attendee role or the host role is a choice that a macOS Zoom Meeting SDK app makes in its business logic, using `0` for attendee and `1` for host. According to the Zoom plugin's macOS Meeting SDK reference in the knowledge-work-plugins GitHub repository, that number is held in `ZOOM_ROLE`, a variable the reference lists as required.